An amateur-astronomy club wants a planning bot whose interface passes in a string and gets a string back, even when an observing session runs all night and the history gets very large.

A small TypeScript function using compaction fits. Compaction is a beta Claude API feature on Fable / Mythos 5/5.1/5.2, Opus 4.6+ and Sonnet 4.6+ that summarizes earlier context at a default trigger of 150K input tokens.

```typescript
import Anthropic from "@anthropic-ai/sdk";

const client = new Anthropic();
const messages: Anthropic.Beta.BetaMessageParam[] = [];

async function chat(userMessage: string): Promise<string> {
  messages.push({ role: "user", content: userMessage });

  const response = await client.beta.messages.create({
    betas: ["compact-2026-01-12"],
    model: "claude-opus-5-6",
    max_tokens: 16000,
    messages,
    context_management: { edits: [{ type: "compact_20260112" }] },
  });

  messages.push({ role: "assistant", content: response.content });

  const textBlock = response.content.find(
    (b): b is Anthropic.Beta.BetaTextBlock => b.type === "text",
  );
  return textBlock?.text ?? "";
}
```

The full `response.content` goes into the history so that any `compaction` block is sent back later. The type guard picks out the text block for the caller, and an empty string is returned when there is none.